The `disable_parallel_tool_use` flag lives inside the `tool_choice` object of a Claude API request, not at the top level. Setting it to `true` switches off parallel tool use, the on-by-default behavior that lets Claude call multiple tools in a single response.

```json
{"type": "auto", "disable_parallel_tool_use": true}
```

What the flag does depends on the `tool_choice` type beside it. With `auto` it allows at most one tool call. With `any` or `tool` it requires exactly one, and models without forced tool use return a 400 error for those two types.